An income statement that compares one period with another comes from the `/income-statement` command of the Finance plugin for Claude. Breaking a variance down into drivers, using waterfall analysis, is the work of `/variance-analysis`. Workpapers for Sarbanes-Oxley (SOX) compliance testing are produced with `/sox-testing`. Whichever of the three commands is used, the results call for review by qualified financial professionals ahead of any reporting or filing.